A car repair assistant gains access to a slow parts supplier lookup only once a fault is diagnosed, and loses it again when the quote stage begins. The developer worries about a lookup that is still running when the tool goes away.

Mid-conversation tool changes, a beta feature of the Claude Messages API, work with async tools. A custom tool that a `tool_addition` block defines can have async calls, and a call still accepts late results (results sent after its first one) after a `tool_removal` block withdraws its tool. The supplier's answer can be delivered as normal.

The wait tool, which Claude calls to wait for async work, needs more care. In a request with a running result or a late result, it must be available after the last message, or the request returns a 400 error. On a message thread, expect a 404 error for running or late results of the added tool.